Checking QuickBooks Capital loans, viewing peer lending benchmarks and looking up payroll details can all be done from Claude, as can adding an employee or setting base pay when the need arises. The tool behind this is the Intuit QuickBooks Plugin, whose claude.com listing promises "fast read-only answers on payroll and QuickBooks Capital."